**Starting versions for kept thinking: Opus 4.5, Sonnet 4.6, Haiku 5.5**

Claude Opus 4.5 is the first Opus model, and Claude Sonnet 4.6 the first Sonnet model, to keep earlier thinking blocks in context by default; later models in both families do the same. Claude Haiku 5.5 also keeps them, as does each Claude Fable and Claude Mythos model. Thinking blocks carry Claude's reasoning. On these models they stay part of the cached prefix (the stored opening portion of the prompt) even after the user adds content that is not a tool result, so prompt caching remains valid.